If commands in the Claude `ant` CLI start running under `work` after you ran `ant auth login --profile work`, that is expected. Naming a profile (a stored sign-in) at sign-in, whether by `--profile` or `ANTHROPIC_PROFILE`, activates it. From then on, commands and sign-ins that specify no profile fall back to it, where earlier they would have used `default`. To see which one is in effect, look for the asterisk in the output of `ant profile list`. To go back, run `ant profile activate default`.